# Worked example: briefing Claude Code and naming the session

A developer is midway through an authentication refactor and wants every Claude Code session to open with the branch, the uncommitted files, and the active issue already known. She also wants the session labelled `auth-refactor`. A `SessionStart` hook, a handler that runs when a session starts or resumes, covers both with a single JSON output:

```json
{
  "hookSpecificOutput": {
    "hookEventName": "SessionStart",
    "additionalContext": "Current branch: feat/auth-refactor\nUncommitted changes: src/auth.ts, src/login.tsx\nActive issue: #4211 Migrate to OAuth2",
    "sessionTitle": "auth-refactor"
  }
}
```

**Step 1: the briefing.** The three lines in `additionalContext` reach Claude's context at the start of the conversation, before her first prompt.

**Step 2: the label.** `sessionTitle` sets the title. It takes effect when the hook's `source` input is `"startup"` (a new session), `"resume"`, or `"fork"`.

**A shorter variant.** Suppose she drops the title. The hook then only adds context, and it can skip JSON altogether:

```bash
echo "Active issue: #4211 Migrate to OAuth2"
```

This works because Claude Code feeds a SessionStart hook's plain-text stdout into Claude's context.

**Sharing it as a plugin.** Later she moves the titled version into a plugin for her team. Timing now matters. When a plugin finishes installing after the SessionStart hooks have already run, Claude Code disregards its `sessionTitle`, and it does the same with `initialUserMessage`, the field that supplies a first user message. Her teammates need the plugin installed before they start the session.